Deshawn maintains a Go payments service and wants Claude Code to explain every change in short bullet points while coding the same way as before. He writes a custom output style, a Markdown file of instructions that sets Claude's tone and format for a session.

One frontmatter field matters here. Claude Code's full system prompt has a section of built-in software engineering instructions, and a custom style omits that section by default, because `keep-coding-instructions` defaults to `false`. Setting it to `true` keeps the section alongside the style:

```markdown
---
name: Bullets
keep-coding-instructions: true
---

Explain each change in short bullet points.
```

Only the full system prompt includes that section. Some models get a shorter prompt, where the field does nothing unless `CLAUDE_CODE_SIMPLE_SYSTEM_PROMPT` is set to `0`. A style for non-coding work, such as a writing assistant, leaves the field out.